What should the explanation in a worked example say? A developer is building a classroom tool on Claude Fable 5.1 that compares how newspapers covered a local event. She has a model answer but no sentence explaining it.

Anthropic's sample for handling retrieved sources with Claude Fable 5.1 compares two outlets' coverage of a bridge closure and then gives this rationale:

```text
<rationale>CORRECT: The response is organized around where the two outlets agree and differ, not as a walk through either article. Each outlet's reporting is conveyed in one or two sentences of the assistant's own indirect speech. One short marked phrase from one source; every other claim is reworded. The response is still specific and complete.</rationale>
```

It opens with "CORRECT:" and names what to imitate: comparison by agreement and difference, brief indirect speech, one short marked quote, everything else reworded, and no loss of detail. It goes in the system prompt after the example request and response.